Two colleagues want security help at different moments. Fatima has finished a feature branch and wants one check for vulnerabilities before opening a pull request. Jonas would rather have flaws in Claude's code caught while it is still being written.

Claude Code has a tool for each. Fatima runs this command, which performs an on-demand security pass over the changes on her current branch:

```
/security-review
```

Jonas wants the Security guidance plugin, which has Claude review and fix vulnerabilities in its own code changes during the session. The difference is timing and target: `/security-review` runs when asked and looks at the current branch's changes, while the Security guidance plugin works during the session on the changes Claude itself makes.